Keeping a long background job alive through API trouble takes explicit code in an async tool loop on the Claude Messages API. The application catches overload and connection errors and, as long as calls are running, sends the request again after a delay, up to a limit. Without that code, Anthropic's Python tutorial loop ends and halts its running work in two cases: the SDK doesn't retry the error, or its final retry fails. The built-in margin is typically less than a minute, more if the API specifies a wait time, and it comes from the client setting `max_retries=10`.